**We run the same `claude -p` task for lots of users on different machines and want better prompt-cache reuse. Is there a Claude Code option for that?**

Try `--exclude-dynamic-system-prompt-sections`. It moves per-user context, such as the auto memory location, out of the system prompt and into the first user message, which improves prompt-cache reuse across different users and machines running the same task. Use it with `-p` for scripted, multi-user workloads like yours:

```bash
claude -p --exclude-dynamic-system-prompt-sections "query"
```

Check your script for one conflict first. The flag applies only with the default system prompt, and Claude Code ignores it when `--system-prompt` or `--system-prompt-file` is set.